**Q: I was browsing Anthropic's k12-teacher-skills repo on GitHub and found a file about math pedagogy. What uses it?**

That file is `references/math.md`, titled "Math — lesson pedagogy", in the repository anthropics/k12-teacher-skills. The `k12-lesson-plan-creation` skill loads it when the subject of the lesson is math, and its full path is `plugin/skills/k12-lesson-plan-creation/references/math.md`. The skill builds classroom-ready, standards-aligned lesson plans, optionally aligned to a teacher's curriculum. It is one of four agent skills included with Claude for Teachers; the other three are `k12-lesson-differentiation`, `k12-lesson-prep` and `k12-check-for-understanding`. The math file holds the subject-specific instructions: what to clarify with the teacher, how to ground the lesson in standards, how to sequence it and how to build the problem set.